**Q: TypeScript, Claude Agent SDK. What type does a hook function get, and where in `query()` does it go?**

Import `HookCallback` from `@anthropic-ai/claude-agent-sdk` and use it as the function's type. The signature is `async (input, toolUseID, { signal }) => {...}`. Registration happens in the `options.hooks` object of `query()`, keyed by event name, where each entry holds a matcher and an array of callbacks:

```typescript
import { query, HookCallback } from "@anthropic-ai/claude-agent-sdk";

const protectEnvFiles: HookCallback = async (input, toolUseID, { signal }) => {
  return {}; // no decision; add your checks here
};

for await (const message of query({
  prompt: "Create a .env file",
  options: {
    hooks: {
      PreToolUse: [{ matcher: "Write|Edit", hooks: [protectEnvFiles] }]
    }
  }
})) {
  console.log(message);
}
```

This runs `protectEnvFiles` before tool calls (`PreToolUse`), and only for the Write and Edit tools.